A project ID that never existed or was deleted produces one of two messages in the Claude Compliance API, depending on the endpoint called. Deleting through `DELETE /v1/compliance/apps/projects/{project_id}` yields `No project found with provided id, or it has already been deleted.` Reading the project's detail, attachments, or collaborators yields `No project is found with the provided id.` Each arrives as HTTP status 404 with the error type `not_found_error`.